**How to move a data-extraction app into a CMEK organization on Claude Platform**

Customer-managed encryption keys (CMEK) encrypt Claude Platform data with a key that your organization controls. These steps suit an app that pulls fields out of invoices with the Claude API and relies on structured outputs.

1. **Confirm the workspace can take a key.** You can attach a key only to a workspace with **Standard data retention** (30 days) or to one that uses Enterprise Frontier Safeguards (beta). If the workspace was set up for zero data retention (ZDR), check it against those two conditions first.

2. **Check the model.** Structured outputs are turned off in CMEK organizations for Claude Fable and Claude Mythos models. The restriction includes `strict: true` on tools, so search your tool definitions as well as your output settings. With other models, the data that structured outputs store at rest is encrypted with your key.

3. **Plan where prompt drafts live.** In a workspace that uses your key, the Playground in the Claude Console has **History** and **Share** turned off, and new prompts and responses aren't saved in the browser. Members who tune extraction prompts there should copy out anything they want to keep.

4. **List every beta or research preview feature the app uses.** One that isn't named in Anthropic's CMEK coverage documentation for Claude Platform might not be covered by CMEK.

5. **Review the changes as a team before setup.** Go through Anthropic's list of features that CMEK turns off or changes. That list is not exhaustive, so a feature's absence from it doesn't prove that the feature is unaffected.